Helen is the technology director of a US K-12 district. Scattered teachers already use Claude under their district email addresses. She has no shared place to manage those accounts, and she would like one agreement that covers all staff.

A Claude for Teachers school or district organization, which is a free Claude Enterprise organization, addresses both points. It comes with one set of K-12 terms and a data processing agreement, accepted once for everyone. It includes the standard Enterprise admin controls: verified domains, single sign-on (SSO), automatic account creation, roles, usage, and the Compliance API. It also provides a way to bring existing teacher accounts on the district's domain into the organization, although not everything in those accounts can move. Helen would apply at claude.ai/k12districts with her district email, as an administrator able to accept the terms for all staff.